**Desktop extensions under the HIPAA configuration**

Desktop extensions connect Claude to other tools. In a Claude Enterprise organization with the HIPAA configuration applied, which brings local Claude Code and Cowork sessions under Anthropic's Business Associate Agreement (BAA), each extension is off until an Owner adds it to the Desktop extension allowlist in Organization settings > Connectors. Being on the allowlist does not make an extension covered. The BAA excludes desktop extensions, so members must keep protected health information (PHI) out of them.